**A colleague told me cue-decks can rework a deck as well as build one from scratch, and that it isn't limited to slides. Is that accurate?**

Your colleague has it right. cue-decks is one of the two components included in Cue — Beyond Slides, a plugin in the Claude marketplace, and its description says that it both creates and revises work in cue. Four formats are covered: animated presentations, pitch decks, workshop slides and print-ready documents, so it goes beyond slides. The description also says when to use cue-decks. Among the listed uses are a requested cue draft and a presentation built from notes with a private preview.